**`Base64PdfSource` inside a user message**

`Base64PdfSource` wraps an encoded PDF for the Claude API C# SDK and assigns two of its own properties, `MediaType = "application/pdf"` and `Type = "base64"`, leaving `Data` to the caller. It becomes the `Source` of a `DocumentBlockParam`. That block shares a `List<ContentBlockParam>` with a `TextBlockParam` holding the instruction, and the list is the `Content` of a `UserMessageParam`.

```csharp
new UserMessageParam {
    Content = new List<ContentBlockParam> {
        new DocumentBlockParam { Source = new Base64PdfSource { Data = base64String } },
        new TextBlockParam { Text = "Summarize this PDF" },
    },
}
```